**I've been counting `claude_plugin_downloaded` events as every time a plugin's files reach a client. A colleague enabled a plugin in Claude, it synced later, and no download event appeared. Why?**

That activity does not log every fetch. In the Claude Compliance API feed (`GET /v1/compliance/activities`), a plugin the member enabled in Claude appears as `claude_plugin_enabled`, and its later delivery by a client's background sync is not recorded again.

Two other cases produce no `claude_plugin_downloaded` activity: re-syncs, and fetches that only display the plugin's files in the browser. The activity is written for a member's explicit install, update or download, and for a fetch that creates the member's install record. Request both types to cover your colleague's case:

```
GET /v1/compliance/activities?activity_types[]=claude_plugin_downloaded&activity_types[]=claude_plugin_enabled
```